# Handover note for the next administrator of our Claude Managed Agents server

You're inheriting a self-hosted Claude Managed Agents server at `https://cma.example.com`. It serves a browser console at that same address. Here is what I configured and what people will ask you.

**Sign-in is finished.** It is a one-time administrator task made of single sign-on with the terminal login, HTTPS, and adding the console's address in the identity provider. If you build another server, repeat all three there, then test by opening its console and signing in. A console that says logging in isn't set up on this server is waiting for that work.

**Two identity provider entries belong to the console.** Both are on the application registered for the terminal login, so leave them in place during cleanups:

- Second redirect URI: `https://cma.example.com/`. The trailing slash is part of it.
- Origin allowed for cross-origin (CORS) requests: `https://cma.example.com`.

**Environments come from you.** Administrators create them. When someone reports that a session's first tool call never runs, open the environment's **Workers** tab. Built-in tools of a blank agent, like `bash`, execute on a worker, and with no worker polling the environment the call waits until one runs it.

**The console is on because that's the default.** Should the team decide to drop it, set this in the settings file and restart the servers:

```yaml
console:
  serve: false
```

Add the `console` section if it's missing, or put `serve: false` in the existing one. Application owners may worry about this change. The server only stops serving the webpage, while agents and sessions carry on through the API.